Lack of time, rather than job scope, kept some tasks undone at the AI security company Cyera: the work always belonged to the role, and employees using Claude are now noticing that. Enjoyment rises considerably, in the same observer's opinion, when people start making things because it is fun for them. Both observations come from Joe Tustin, Cyera's Principal Technologist for Applied AI, in a Claude customer Q&A.